**Budget amounts are in cents**

`budget` caps spending in Claude Managed Agents (beta), and its amount is expressed in cents: "500" means $5, and "2000" means $20. Set it on each session and on each deployment, sized to what you expect a run to cost. The C# and Go SDKs spell the field `Budget`.